Projects and project tags in Usage and Cost Analytics API reports are self-reported. People pick the claude.ai project where they work, and people set that project's tags, which are labels such as `cost_code` = `CC-4410`. Claude performs no check that the work belongs to the project or the tag. Claude Enterprise organizations with access to project tags should plan for this before charging costs back from these beta reports.